**Q:** Building an inventory screen for a Claude Tag Bundle's credentials. Which calls create, list, and fetch one?

**A:** Three requests in the Claude Tag API, which is in beta and limited to Claude Enterprise organizations, cover that screen. All of them are relative to `https://api.anthropic.com/v1/organizations/claude_tag/bundles/{bundle_id}`:

```
POST /credentials
GET  /credentials
GET  /credentials/{credential_id}
```

The `POST` adds a credential and sends the new credential back, so you can show it right away. The plain `GET` returns the Bundle's credentials as a paginated list, which means your inventory code should be ready for more than one page. The `GET` with a `credential_id` returns that single credential for a detail view. Authenticate each call with an Enterprise Admin API key and include the Claude Tag API headers.